**Linked in the test app, refused in the other one**

A profile that a customer linked only through your separate test app has no link to any other app of yours. In Claude Platform OAuth linked billing (beta), billing it from another app gets 403 `user_profile_billing_not_authorized`. An ended connection gets the same error; there the profile shows as **Unlinked** and `last_revoked_reason.type` gives the reason. Either way, `bill_to: "self"` is the only billing available until the customer links through this app or links again. The connection status names the two cases: `not_connected` for the first and `disconnected` for the second.